**Q: I've been hunting through the Foundry deploy dialog for a hosting switch. How do I choose whether Claude runs on Azure or on Anthropic infrastructure?**

The choice sits under **Model version**. In Claude in Microsoft Foundry, that setting determines the hosting option: Hosted on Azure or Hosted on Anthropic. In the new Foundry portal, select **Deploy** on the model card and then **Custom settings**. Expand **Model version settings**, open the **Model version** dropdown, and select the version whose label shows the hosting option you want.

Watch out for **Default settings**. For a model offered in both hosting options, that path automatically configures the deployment as Hosted on Azure. To get Hosted on Anthropic for such a model, go through **Custom settings**.